**What goes in SPIRE's `server.conf` for Claude API federation?**

Set `jwt_issuer` to the public URL of the OIDC Discovery Provider, the helper that publishes your trust domain's discovery document and signing keys. This snippet shows only the settings relevant to Anthropic's Workload Identity Federation (WIF) in `discovery` mode, so merge it into your full deployment config:

```text
server {
    trust_domain         = "prod.example.com"
    jwt_issuer           = "https://oidc-discovery.prod.example.com"
    default_jwt_svid_ttl = "5m"
    # ...
}
```

SPIRE Server copies `jwt_issuer` into the `iss` claim of each JWT-SVID, the signed workload identity token, and Anthropic matches that claim to your registered federation issuer. The `"5m"` lifetime equals SPIRE's built-in default and sits below the issuer maximum, which defaults to 1 hour.